A staff engineer at a logistics company has been asked whether the dispatch system should move to another programming language. She wants a grounded answer before anyone writes new code, and she doesn't know where to begin.

Anthropic's Claude Code Migration Kit, in the GitHub repository anthropics/code-migration-kit-with-claude-code, has a starting point for this: the prompt `prompts/00-feasibility.md`. It is run before anything else in the kit and has no prerequisites. It produces a feasibility report on the language migration and ends in a verdict.

She fills in two placeholders. `[target language]` is the language she is considering, and `[kit path]` is where the kit sits. If she cloned it with `git clone <kit> ./migration-kit`, that folder is the kit path. The prompt has Claude read `[kit path]/README.md` first and then survey her codebase.